`/hookify`, when run without arguments, makes the Hookify plugin analyze the recent conversation and auto-generate rules from behaviors the user has corrected. Hookify rules are guardrails that warn about or block unwanted behaviors in Claude. This use differs from passing the command an explicit instruction, where the rule is created from the user's own natural-language wording.

```
/hookify
```